Whether a given user, device and network can support an acceptable experience is something an app may need to know before any real-time media begins. That one question is what the Zoom Probe SDK exists to answer, according to the probe-sdk skill. The skill belongs to the Zoom plugin for Claude, which is partner-built and published in the anthropics/knowledge-work-plugins repository on GitHub.